**Was that lever rejected, or never tested?**

Someone reading the outcome of an eval-based Claude API latency search can see what was skipped, because each untried lever, unrun configuration and uncrossed combination is named with an estimated size and a testing price. This holds whether the plan finished, the target was met, funds or time reached the reserve, or the user stopped. It is also possible that today's setup takes both result slots, at current cost and within the cost limit, and then the finding reads "no changes recommended". Both belong to the report of a measured latency search.